# Porting a screen-operating agent on Amazon Bedrock to Claude Haiku 5.5

Consider an agent that runs on Amazon Bedrock, reads screenshots and clicks through a desktop application with computer use, the capability that lets Claude operate a computer. It calls Claude Haiku 4.5 today. Three values in its configuration deserve attention.

**The model ID depends on the endpoint.** Amazon Bedrock has two endpoints with different naming:

- `bedrock-runtime`: `global.anthropic.claude-haiku-4-5-20251001-v1:0` becomes `global.anthropic.claude-haiku-5-5`. A regional prefix can stand in for `global.` on both models.
- `bedrock-mantle`: `anthropic.claude-haiku-4-5` becomes `anthropic.claude-haiku-5-5`.

Before choosing, confirm that the endpoint serves Claude Haiku 5.5 in your region. AWS's model card for Claude Haiku 5.5 gives the regions for each endpoint.

**The computer use version has two valid targets here.** An agent that declares `computer_20250124` moves to the `computer_toolset_20260801` toolset. Because this agent runs on Amazon Bedrock, `computer_20251124` works as well. That alternative is specific to Amazon Bedrock, so a team that shares the code with another platform would pick the toolset.

**The resize constants must match the model.** Suppose the agent rescales the points or bounding boxes that come back so they line up with the original screenshot. That arithmetic has to use Claude Haiku 5.5's limits: 2,576 pixels on the long edge and 4,784 visual tokens. Claude Haiku 4.5 used 1,568 pixels and 1,568 visual tokens. If the old numbers stay in place, the coordinates can be wrong while every request succeeds, since no error flags the mismatch. Compare a few rescaled points against a large screenshot before trusting the port.